**I'm the admin for our Claude Code rollout. Developers complain that they have to approve our managed settings again whenever they log back in or switch orgs. Is there a fix?**

Have them update. Claude Code 2.1.224 (August 7, 2026) changed managed settings, meaning the settings your organization applies, so that the approval prompt stopped reappearing after a re-login or an organization switch.

The change carries a condition: it holds when the organization's settings are unchanged. It covers the repeat prompts your developers describe, where they are asked again about settings that haven't moved. Anyone still seeing those repeats can run `claude --version` and confirm that the result is 2.1.224 or later.